How many people work at a business is something the owner still answers in the onboarding interview, even when the company's website offers hints. Staff photos, "our team" content and a count of locations can be compared against the owner's answer, but they never take its place. That rule for team size signals is part of the website research instructions in smb-onboard, a skill in Anthropic's Small Business plugin.